Two developers of a wedding seating planner disagree. When old reasoning stops matching an edited chat, one wants the Claude API call to fail loudly, and the other wants it to go through.

Both outcomes are available through `thinking.block_binding.prefix_mismatch_behavior`, a beta setting enabled by the header `thinking-binding-controls-2026-08-01`. It governs thinking blocks that fail the prefix check, the comparison of `system`, `tools` and earlier messages with what preceded a block when Claude produced it.

With `"error"`, the API rejects the request with a 400 error that names the first invalid block. With `"drop_block"`, the API removes the invalid blocks and the request succeeds. If the value is unset or `null`, the model decides: Claude Opus 5.6 returns a 400 error, while Claude Opus 5.5 might return one or let the blocks through. Message Batches API items with the setting unset get no error, and the API can drop the failing blocks.